**Which workloads actually benefit from task budgets? Deciding whether to add them to our migration agent.**

An agent of that kind is a good candidate if it makes many tool calls and decisions before it finalizes its output and waits for the next human reply, because that is where the feature works best. Task budgets, in beta on the Claude API with the `task-budgets-2026-03-13` header, give the model an advisory token allowance for the full agentic loop. Consider one when each job has a predictable cost or latency ceiling that you need to enforce, or when you want a supported model such as `claude-sonnet-5-6` to manage its own token spend over a long-horizon task. Wanting a summary or progress report near the limit is another reason to use one.